A car-wash subscription service is winding down a pilot workspace and wants to unhook it from the company's Amazon S3 bucket. The developer assumes that the `ant` CLI fills in every header, as it did when the bucket was registered.

Detaching is a different kind of request. For customer-owned storage in Enterprise Frontier Safeguards (beta), attaching and detaching are workspace requests that set `inference_data_privacy`, and on those the CLI does not send the `efs-2026-10-01` beta header. Add it to the command:

```bash
--beta efs-2026-10-01
```

The SDKs, including Python, TypeScript, and C#, behave the same way: pass `efs-2026-10-01` to the SDK yourself on any workspace request that sets `inference_data_privacy`. The credential (an `org:admin` access token) and the `anthropic-version` header are still sent for you.